Six months after a figure went into a draft, a journal referee asks a cancer biologist how one panel was calculated. The student who made it has graduated, and nobody remembers which script or software setup was involved.

Claude Science, Anthropic's research product inside Claude, addresses this with provenance, meaning the record of how a result was made. Artifacts created in Claude Science, such as figures, tables and notebooks, include the exact code behind them and the environment that code ran in. Anthropic designed this record so that anyone on a team can reproduce results months later, and so that those results can be edited or defended. Had the panel been made in Claude Science, the biologist could look at the figure's own code and environment to answer the referee.